Claude in Microsoft Foundry is hosted on Azure, and Anthropic keeps two roles in that arrangement. Anthropic operates the inference, which means it runs the Claude models that answer requests, and Anthropic is the data processor. The customer, for its part, works through the Azure authentication, billing, and governance controls that its teams already use.